**One key, five reachable hosts**

Imagine a Claude Managed Agents (beta) environment that opens five hosts, while a vaulted key is meant for just one. If that credential is `unrestricted`, the real key can be substituted into requests to all five. Confining it takes an exact host list with no wildcard, no shared-hosting domain, and no header-echoing host, and the key should also be kept to request headers. The two controls, both set on each environment variable credential, are `networking: limited` (field `Networking` in C# and Go) and `injection_location`.